A board member at a growing software company keeps asking why a team that already ships would overhaul how it builds. Deepgram, the speech-model startup, has an answer on record in Anthropic's case study. Its engineering surface spans inference, APIs, SDKs, billing, integrations, infrastructure and apps, and traditional workflows could not cover all of it fast enough. Kris Efland, Deepgram's VP of Engineering, pointed to outside pressure as well: competitors, and startups the company hadn't even heard of yet, were building AI-native, and the cost of code generation was approaching zero. He put the consequence this way: "If we don't ship it, someone else does, and customers follow whoever ships." That reasoning led Deepgram to rebuild its engineering on Claude.